**Q: Can I drop the cert renewal line straight into crontab, or is there a way to try it first? This is a brand-new MCP tunnel for Claude Enterprise on Docker Compose.**

Try it by hand once before you schedule it. Swap in the real path of your deployment directory, for example:

```bash
cd /opt/mcp-tunnel && docker compose run --rm -T setup renew-cert --output=dir:/data --renew-before=720h
```

On a new install, look for this in the log:

```
server certificate not yet due for renewal; skipping
```

That line is the expected result, since the 90-day certificate is renewed only when 30 days or less remain. Then schedule the same command daily. Installs that use your own server certificate skip all of this.